**Why does every event from my Agent SDK service show the same user?**

*My chat app runs on the Claude Agent SDK and has hundreds of people using it. In my OpenTelemetry backend, the identity fields on all the events are identical. Is something broken?*

Nothing is broken. The Claude Agent SDK runs the Claude Code CLI as a child process, and the CLI attaches identity attributes to every OpenTelemetry event based on the credential it uses to call Anthropic. When one deployment serves many end users, those attributes describe your service's credential, not the person on whose behalf the agent acted. To tell your users apart, add your own end-user identity as resource attributes through `OTEL_RESOURCE_ATTRIBUTES` on each `query()` call, with the values percent-encoded.